Luis runs marketing for a climbing gym and is weighing whether to make branded gear through Claude. He first wants to know if the add-on has anything for working with pictures and a company's visual identity.

The Fourthwall plugin in the Claude marketplace, which turns a logo or image into products such as t-shirts and mugs, lists its tools by name. Two mention images, and six begin with `brand_`:

```
analyze-image
confirm-image-upload
brand_analyze
brand_analyze_start
brand_analyze_status
brand_extract_assets
brand_extract_assets_start
brand_extract_assets_status
```

The brand tools come in two sets of three. Both `brand_analyze` and `brand_extract_assets` appear alongside a `_start` and a `_status` companion. The two image tools are written with hyphens, while the brand tools use underscores. These names show Luis that image analysis, upload confirmation, brand analysis and asset extraction all figure in the list.